Mei, a senior analyst reviewing a colleague's post-results note, sees only a short passage on what the business does and no spreadsheet attached. She wonders whether to send it back. By the standards of the earnings-analysis skill, from the earnings-reviewer plugin in Anthropic's financial-services repository, neither point is a defect.

An earnings update gives company background just a brief mention and treats an XLS model as optional. Its audience is clients already familiar with the company, and the skill says not to rehash background extensively. The expectations differ for an initiation report, which covers the complete company: it devotes 6-10 pages to company background and requires an XLS model. Mei would have grounds to object on these two points only if the document were an initiation report.